**Q: We just bought Claude Enterprise and I've built our groups. Is there a formula for deciding which team gets which Claude product?**

There isn't one. The choice in front of you is surface access, where a surface means a place members use Claude, such as Claude chat, Claude Cowork, Claude Code or Claude for Microsoft 365. You decide two things for every group: which surfaces it receives, and at what point in the rollout each one is switched on for it. Anthropic's deployment guidance treats this as a judgment call, so no fixed rule will produce the answer for you. You weigh what each group does day to day against your rollout objective and time each grant to match, instead of turning everything on at once.